**carta-consolidating-financial-reports**

`carta-consolidating-financial-reports` is a skill included in the Carta Investors plugin on the Claude marketplace. It builds multi-entity consolidating financial reports in Excel. The reports it covers are the consolidating P&L (income statement), the balance sheet and the trial balance, and a user can have one of them or all three.